**Q: I assumed a single Spring starter would give me both MCP and Claude. What goes in my pom.xml?**

The Java Spring AI example of a Model Context Protocol (MCP) client requires two Maven dependencies. One is the MCP client starter and the other is the Anthropic model starter. They share the groupId `org.springframework.ai`:

```xml
<dependency>
    <groupId>org.springframework.ai</groupId>
    <artifactId>spring-ai-starter-mcp-client</artifactId>
</dependency>
<dependency>
    <groupId>org.springframework.ai</groupId>
    <artifactId>spring-ai-starter-model-anthropic</artifactId>
</dependency>
```

`spring-ai-starter-mcp-client` creates the `McpClient` instances from your server configuration. `spring-ai-starter-model-anthropic` is the second required dependency for the Claude-powered chatbot, and the example supplies the Anthropic key through the `spring.ai.anthropic.api-key` property.